One number controls everything in a forum-software developer's agent script: raising it allows a longer to-do list but launches every worker at once, and lowering it cuts the list short.

Anthropic's orchestration mode example for the Claude API, which fans a task out to parallel subagents on `claude-opus-5-6`, splits that number into two constants. `MAX_TOTAL_SUBTASKS` is the most prompts a single fan-out accepts, and `MAX_CONCURRENT` is the most subagents in flight at any moment. In the Python version:

```python
MAX_CONCURRENT = 10

subtasks = all_subtasks[:MAX_TOTAL_SUBTASKS]
dropped = len(all_subtasks) - len(subtasks)
```

With separate limits, the model can plan a large backlog without all of it launching together. One exception matters if the forum's tooling is written in PHP: the PHP port runs subagents sequentially and ignores `MAX_CONCURRENT`.